No end date, nothing the end customer can do to clear it, and no plan from Anthropic to resume service where it applies: those traits describe the action that ends service for a Claude Platform user profile. Anthropic has stopped serving the customer within its scope. The entry in the profile's `enforcement_actions` has `type` set to `ban`, and `enforcement_status` shows `banned` while it's open, although Claude Platform on AWS doesn't always report actions in these fields.